The PicPay plugin on the Claude marketplace lists 17 tools. Judging by their names, they cover account balance, statements, bill slips, cards and card invoices, investments, piggy banks, Pix and Open Finance. The list opens with `balance_account_get` and closes with `open_finance_prepaid_balance_get`, and every name ends in either `_get` or `_list`.